**An inventory of the `unmapped` object**

Every event that your pipeline converts from a Compliance API Security posture activity to the Open Cybersecurity Schema Framework (OCSF 1.6.0, an open schema for security events) uses an object named `unmapped`. It holds activity fields that have no OCSF attribute, each under its Activity Feed name. An `attested` event might contain this:

```json
"unmapped": {
  "action": "attested",
  "actor": { "type": "user_actor" },
  "organization_id": "org_01JuY4bkwkH1x4PodBJaWmh2"
}
```

**`organization_id`.** The organization has two identifiers. `organization_uuid` goes to `metadata.tenant_uid`, next to `metadata.uid` (the activity `id`) and `metadata.event_code` (the activity `type`). The `org_`-prefixed one stays here. None of these values is altered.

**`actor.type`.** The nested shape mirrors the activity. It is distinct from the top-level OCSF `actor`, which comes with the `host` profile, an optional attribute set that you add to `metadata.profiles`.

**`action` and `previous_status`.** On an `org_security_control_attestation_updated` activity, the raw action and the attestation's value before the change are copied here unchanged. The current details go elsewhere: `status` to `entity.data.status` and `review_date`, the end date of the attestation, to `entity.data.review_date`, also unchanged.

**Anything unfamiliar.** A field that your handler was never written for belongs in `unmapped` too, so the list above is not a fixed allowlist.

The sample has no `previous_status` key. That is what the event looks like when the activity lacks the field or sets it to `null`, because the mapping leaves such attributes out.